During code review at a company that makes a fitness-class scheduler, a teammate flags the setup script: "You define the agent's container here, but I don't see the beta version string anywhere. Won't this call be rejected?"

The script is correct as written. It uses the TypeScript SDK to create a Claude Managed Agents environment, the reusable template from which agent containers are started:

```ts
const env = await client.beta.environments.create({
  name: "my_env",
  config: {
    type: "cloud",
    networking: { type: "limited", allow_package_managers: true, allow_mcp_servers: true },
  },
});
```

When an environment is created through `client.beta.environments.create`, the SDK attaches `managed-agents-2026-04-01` on its own. The developer supplies only the `name` and the `config`, and has no version string to add to this call. The reviewer's concern needs no code change.